Ravi's Claude Agent SDK release bot couldn't call its GitHub tools, so he tried `permissionMode: "acceptEdits"`. Nothing changed. He switched to `permissionMode: "bypassPermissions"`, the tools worked, and a reviewer flagged the pull request.

The reviewer has a point. `acceptEdits` doesn't auto-approve MCP (Model Context Protocol) tools at all; it covers only file edits and filesystem Bash commands. `bypassPermissions` does auto-approve MCP tools, but it also disables most other safety prompts, which is broader than the bot needs.

For MCP access, `allowedTools` is the preferred option over permission modes. A wildcard entry grants exactly the wanted server and nothing more:

```typescript
allowedTools: ["mcp__github__*"]
```

With this line, Ravi can drop `bypassPermissions` and still have every tool from the server keyed `github` approved. In the Python SDK the option is `allowed_tools`.